**Worked example: from a prompt to the Similarweb tool list**

The Claude marketplace listing for the Similarweb plugin offers two sample prompts:

- "Show me Nike's traffic sources breakdown"
- "What keywords is Adidas ranking for?"

Each matches one of the activities that the listing says the plugin supports through simple prompts. The Nike prompt is a case of analyzing competitor traffic, and the Adidas prompt is a case of uncovering top keywords. The listing adds two further activities, exploring audience demographics and benchmarking performance across industries, and says that any website or app can be researched with Similarweb's market intelligence data.

Suppose an analyst starts with the Nike prompt and wants to see what else the plugin covers on traffic. The wording of the prompt is close to the name of one tool, `get-websites-traffic-sources`. Five more tools deal with website traffic and ranking: `get-websites-traffic-and-engagement`, `get-websites-website-rank`, `get-websites-referrals-agg`, `get-websites-similar-sites-agg` and `get-websites-top-sites-by-category-agg`.

The analyst's next question might be about who the visitors are. Six tools concern the audience. Two have demographics in their names, `get-websites-demographics-agg` and `get-websites-traffic-by-demographics-agg`. Three have audience in their names: `get-websites-audience-interests-agg`, `get-websites-audience-overlap-agg` and `get-websites-deduplicated-audience`. The sixth is `get-websites-geography-agg`. Matching questions to tools in this way rests on the tool names; the analyst's actual input remains a plain-language prompt like the two samples.